Someone contacting a business for support can start with instant conversational self-service on any of multiple channels, have a complex issue disambiguated through natural language understanding, and get answers and recommendations tailored to their own history and context. When a human agent is needed, the handoff is seamless. Anthropic's case study lists these as the end-customer features of Amazon Connect's Claude-powered assistant, Amazon Q in Connect.